A paralegal named Owen hears that his firm serves Claude from Amazon's cloud, so he files a ticket asking for an AWS login in order to use Claude in Word.

The ticket is unnecessary. His firm uses Bedrock direct, the connection path on which the Claude add-in for Microsoft 365 calls Amazon Bedrock with no gateway in between. Owen opens Word, launches the Claude add-in, and signs in with his ordinary Microsoft work account. The add-in takes his Microsoft Entra ID token, which comes from Microsoft's identity service, and uses it to assume the AWS role that his admin configured. It then calls Amazon Bedrock. He needs no separate AWS credentials. The same sign-in applies to the add-in in Excel, PowerPoint, and Outlook.